The volunteer who maintains an amateur football league's results site wants an agent to work on the site's code. His first idea was to type the GitHub address and his access token into the message to the agent.

Claude Managed Agents has a dedicated place for this: the `resources` array passed when a session is created. In the TypeScript SDK, a repository is one entry of `type: "github_repository"`:

```typescript
const session = await client.beta.sessions.create({
  agent: { type: "agent", id: agent.id, version: agent.version },
  environment_id: environment.id,
  resources: [{
    type: "github_repository",
    url: "https://github.com/owner/repo",
    mount_path: "/workspace/repo",
    authorization_token: process.env.GITHUB_TOKEN,
    checkout: { type: "branch", name: "main" },
  }],
});
```

`url` identifies the repository, and `mount_path` sets where it is mounted. `checkout` selects the `main` branch here. The `authorization_token` is read from the `GITHUB_TOKEN` environment variable, so it does not appear in the code or in the message.